**Keeping personal Claude accounts off a corporate network**

An IT administrator who wants employees on the company network to use only approved organizational Claude accounts, and never personal ones, needs a control that works at the network level. That control should hold for artifacts as well, Claude Docs among them. Anthropic provides it to members of Enterprise plans and Console organizations under the name Tenant Restrictions.